Reviewing a teammate's release pipeline, Kwame notices that it downloads a tool, unpacks it and runs it without checking where the file came from.

The example GitHub Actions workflows for the MCP Registry (currently in preview) check the `mcp-publisher` archive against its Sigstore bundle before extracting anything. They install the verification tool cosign through an action pinned to a commit SHA:

```yaml
- name: Install cosign
  uses: sigstore/cosign-installer@6f9f17788090df1f26f669e9d70d6ae9567deba6 # v4.1.2
```

With `$archive` naming the downloaded archive and `MCP_PUBLISHER_VERSION` holding the pinned release tag, verification precedes `tar`:

```bash
cosign verify-blob \
  --bundle "$archive.sigstore.json" \
  --certificate-identity "https://github.com/modelcontextprotocol/registry/.github/workflows/release.yml@refs/tags/${MCP_PUBLISHER_VERSION}" \
  --certificate-oidc-issuer "https://token.actions.githubusercontent.com" \
  "$archive"
tar xzf "$archive" mcp-publisher
```

The expected certificate identity is the registry repository's `release.yml` workflow at that tag. Kwame asks his teammate to adopt both steps in this order.